The orchestrator strategy is a multimodel design for Claude workloads: a frontier model runs the loop, plans, hands bulk work to lower-cost worker models, and synthesizes their results. Anthropic measured it and found that it won in just two situations. One was routine work with a long cost tail, tested on an easy slice of the BrowseComp benchmark with earlier models. The other was work too large for one context window, tested on an internal defect-search benchmark.